Lena is about to paste her newly deployed agent's web address into a busy community chat so friends can try it. She wonders what, if anything, stops strangers from running up her bill.

She deployed the Modal tier (tier 2) of the Claude Cookbook recipe "Hosting your agent", which hosts a Python Claude Agent SDK agent. Tiers 1 (Docker) and 3 (Kubernetes) assume an authenticating gateway in front of the agent. Modal has none, so `modal_app.py` creates a bearer token for each deploy and hands it to the container as `AGENT_AUTH_TOKEN`:

```python
auth_token = secrets.token_urlsafe(32)
# in the sandbox's secrets list:
modal.Secret.from_dict({"AGENT_AUTH_TOKEN": auth_token})
```

Callers send it in an `Authorization: Bearer <token>` header. That token is the only thing gating the public URL, so Lena should not share both. Anyone holding the pair can spend her Anthropic API budget.